**Q: How do I get all the project tag keys my organization has set up, using the Claude API?**

Call the List Project Tag Keys endpoint, which is one of the Claude API's beta organization endpoints:

```
GET /v1/organizations/apps/project_tag_keys
```

It returns your organization's project tag keys, sorted newest first, so the most recently created key appears at the top. A tag key is the named part of a project tag, and a project holds a value for that key. This endpoint lists the keys themselves. The values on a particular key's list come from a separate call, `GET /v1/organizations/apps/project_tag_keys/{project_tag_key_id}/values`.